**Where's the subscription ID in an MCP notification? I don't see a top-level `id`.**

Look inside `params._meta`. Under the Model Context Protocol (MCP) 2026-07-28 specification, a notification sent on a `subscriptions/listen` subscription carries that subscription's ID under the key `io.modelcontextprotocol/subscriptionId`. A JSON-RPC notification has no `id` field of its own, since it expects no response.

Here is a prompts-list-changed notification belonging to the subscription `listen-1`:

```json
{
  "jsonrpc": "2.0",
  "method": "notifications/prompts/list_changed",
  "params": {
    "_meta": {
      "io.modelcontextprotocol/subscriptionId": "listen-1"
    }
  }
}
```

The same `_meta` key appears on `notifications/resources/list_changed`, `notifications/resources/updated` and `notifications/subscriptions/acknowledged` messages.